**`PreToolUse` hooks that double backslashes on Windows**

A `PreToolUse` hook that doubles the backslashes in Bash commands should be removed from Claude Code on Windows. It hasn't been needed since version 2.1.340, and it can make `rm` delete the wrong files. Claude Code 2.1.341, released December 9, 2026, changed Bash on Windows to refuse most commands whose backslashes such a hook doubled.